**`/logout` and `/login` after a plan change in Claude Code**

Running `/logout` and then `/login` re-authenticates Claude Code, which is the step that makes a subscription upgrade take effect in an existing session. The login token that Claude Code stores reflects the plan held at the time of sign-in, so upgrading on claude.ai isn't enough. The error `Claude Opus is not available with the Claude Pro plan` names both commands for users who changed plans recently. In a session that the Claude Desktop app runs, that message says to `sign out and sign in again` and doesn't name the commands.